A people-operations director doubts that an AI maintainer could do more than fix typos on an internal site. What happens, he asks, when something actually breaks?

Tennr's record with Claude Tag (beta), which brings Claude into Slack, is in Anthropic's September 2026 article. In roughly a month, the team shipped 15+ tickets to its offer portal this way. They included a benefits deep-dive section built from an uploaded PDF one-pager, a "Sign your offer here" banner linking to Dropbox Sign, target bonus fields, and self-service admin controls. Claude handled breakage too. It locked down a publicly exposed copy API the same day it was flagged and fixed an Ashby import bug that kept resetting equity on live offers. When a separate bug briefly showed candidates' variable comp incorrectly, Claude posted a channel-wide notice without being asked.